A video with its subtitles drawn into the picture, saved as a copy in the user's MegaScenes library, is one of the outputs available through the Claude marketplace. The plugin that can produce it also turns the speech in audio or video files from that library into text and SRT subtitles with timestamps. It is listed as Transcription & Subtitles.